**Reviewing the manifest once the import edits are done**

Imagine a service whose upgrade to the `anthropic` Python SDK 1.x turned its only `import httpx` line into `import httpx2 as httpx`. Nothing outside the SDK needs `httpx` any more, so that entry leaves the manifest. If another module still called a different service through it, the entry would remain. The aliased line is a direct import, and direct imports should be declared even when the package already arrives transitively with `anthropic`. The dependency to add is `httpx2`.